The Proxy Mail QA plugin does three things, according to its listing in the Claude marketplace. First, it gives a test email address. Second, it returns the code or link from an email the moment that email arrives, and it never returns the rest of the message. Third, when an email didn't come, it explains why.